**"This URL isn't on a configured GitLab instance"**

A Claude Team or Enterprise owner adding a GitLab-hosted plugin marketplace should respond to this message by checking that the URL's hostname is an exact match for a hostname already configured. A related message, "No GitLab instance is configured for your organization yet," means that no configuration has been added at all. Every GitLab host needs one first, gitlab.com included, and it is added in Organization settings > Git providers.